# Worked example: reading `fetch-claude-metrics.sh`

The Claude Code ROI guide in anthropics/claude-code-monitoring-guide includes a shell script, `fetch-claude-metrics.sh`, that builds a productivity report from live data. It reads Claude Code metrics from Prometheus, the metrics system the guide sets up for dashboards and queries, and feeds them to Claude.

```bash
#!/bin/bash
TOTAL_COST=$(curl -s "http://localhost:9090/api/v1/query?query=sum(claude_code_cost_usage_USD_total)" | jq -r '.data.result[0].value[1] // "0"')
INPUT_TOKENS=$(curl -s "http://localhost:9090/api/v1/query?query=sum(claude_code_token_usage_tokens_total{type=\"input\"})" | jq -r '.data.result[0].value[1] // "0"')
OUTPUT_TOKENS=$(curl -s "http://localhost:9090/api/v1/query?query=sum(claude_code_token_usage_tokens_total{type=\"output\"})" | jq -r '.data.result[0].value[1] // "0"')

claude -p "Using the Linear MCP, analyze our team's velocity and combine with these live Claude Code metrics:

{
  \"total_cost\": $TOTAL_COST,
  \"input_tokens\": $INPUT_TOKENS,
  \"output_tokens\": $OUTPUT_TOKENS,
  \"cost_per_token\": $(echo "$TOTAL_COST / ($INPUT_TOKENS + $OUTPUT_TOKENS)" | bc -l)
}

Generate a comprehensive productivity report with visualizations."
```

Each of the three assignments follows one pattern. A `curl -s` call sends a query to the Prometheus API at `http://localhost:9090/api/v1/query`, and `jq -r` pulls a single value out of the JSON response at `.data.result[0].value[1]`. The trailing `// "0"` makes the value fall back to 0 when nothing is found there.

Only the query text changes between the lines. Total cost comes from summing `claude_code_cost_usage_USD_total`. Both token counts come from summing `claude_code_token_usage_tokens_total`, filtered once with `type="input"` and once with `type="output"`.

The fourth number is calculated rather than fetched. The script adds input and output tokens, divides total cost by that sum, and lets `bc -l` do the arithmetic. The result becomes `cost_per_token`.

All four values land in the JSON object within the `claude -p` prompt. That prompt also refers to the Linear MCP, the server that connects Claude Code to the Linear project tracker, so the report pairs the fetched figures with the team's velocity.